# Worked example: a heat map pane in a Claude Code mod

A mod is a Claude Code plugin whose code can draw interface. Claude Code fires the `ui.render` event before it draws a place such as a pane, and the mod's hook returns a tree of elements. This JavaScript example fills a pane with a heat map of two rows and three columns.

For a grid like this in the terminal, the right element is a single `Raster`, not one `Box` per cell. It takes a `key`, a size in `columns` and `rows`, and `cells`, a base64 string.

```javascript
const DEFAULT_COLOR = 0x01000000

function cellsOf(rows) {
  const numbers = rows.flat().flatMap(([char, color]) => [char.codePointAt(0), color, DEFAULT_COLOR])
  return new Uint8Array(Uint32Array.from(numbers).buffer).toBase64()
}

on('ui.render', { component: 'Pane' }, async ($, e, next) => {
  if (e.requestId !== 'heat') return next(e)
  const { Box, Text, Raster } = $.ui.resolve(e)
  const rows = [
    [['█', 0x2e7d32], ['█', 0xf9a825], ['█', 0xc62828]],
    [['█', 0x2e7d32], ['█', 0x2e7d32], ['█', 0xf9a825]],
  ]
  if (e.surface !== 'terminal') {
    return Text({ children: ['The heat map needs the terminal.'] })
  }
  return Box({
    flexDirection: 'column',
    children: [Raster({ key: 'grid', columns: 3, rows: 2, cells: cellsOf(rows) })],
  })
})
```

`cellsOf` turns each `[character, color]` pair into the three numbers a cell needs: code point, color, and background color. Colors are 24-bit RGB values in hexadecimal, so `0xc62828` is a red. The background here is `0x01000000`, which sits one above the RGB range and stands for the terminal's default color. Every character has to be one cell wide.

Two checks guard the drawing. The `e.requestId` test limits the hook to the pane whose `id` is `heat`, which the mod opens from a command with `$.ui.open({ id: 'heat' })`. The `e.surface` test returns text in apps other than the terminal, because they have no `Raster`.